**`#add_tools` and `#remove_tools` (Anthropic Ruby SDK, beta tool runner)**

`#add_tools` and `#remove_tools` change the available tools mid-conversation in the Anthropic Ruby SDK's beta tool runner. They send the change as a message and leave `tools:` exactly as first passed, since editing `tools:` misses the prompt cache for everything sent so far. Both depend on the `inline-tools-2026-09-15` beta, which the runner does not add for you. `GetTime` and `FindFreeSlots` are tool classes, and `calendar` is your own object:

```ruby
runner = client.beta.messages.tool_runner(
  model: "claude-sonnet-5-6",
  max_tokens: 1024,
  betas: ["inline-tools-2026-09-15"],
  messages: [{role: "user", content: "Find a slot for a 30 minute call with Sam next week."}],
  tools: [GetTime.new]
)

find_free_slots = FindFreeSlots.new
runner.each_message do |message|
  runner.add_tools(find_free_slots) if calendar.just_connected?
  runner.remove_tools(find_free_slots) if calendar.just_disconnected?
end
```